**Q: Our managed MCP server signs users in at a different hostname, and that address relies on the custom headers we configured. Will updating Claude Desktop break it?**

It can, so prepare before computers update. Claude Desktop v18.35363.2 (2026-12-04), along with 18.35363.0, which many computers got first, restricted where a `managedMcpServers` entry's headers are sent. The entry's `headers` and its `headersHelper` output went only to the scheme, host and port of the entry's `url`. A sign-in address at another hostname, or one with a different scheme or port, does not receive them.

When a sign-in address elsewhere needs those headers, you have two fixes. Serve that address at the same scheme, host and port as the entry's `url`, or exempt it at your gateway.